Running a skill's test cases in parallel, producing baselines and grading outputs are parts of a workflow built on subagents, which Claude.ai lacks. An environment that does provide them is Cowork, so the full procedure can be followed there. Severe timeout trouble is the stated exception, in which case executing the test prompts one after another is acceptable. This comes from the "Cowork-Specific Instructions" of skill-creator, a skill in the anthropics/claude-plugins-official repository.